Twelve new billable hours appeared on a home care agency's schedule while its owner, who had recently lost her Director of Operations, was left to sleep. The overnight shift came from an after-hours client call that would previously have gone to voicemail. According to an Anthropic case study, the call was answered, a qualified caregiver located, availability confirmed, and the shift entered into the electronic medical record by Zingage, the AI agent platform built on Claude.